On-call engineers at a hosting company paste screenshots of their monitoring wall into an incident bot, thirty small graphs to an image, and ask which service spiked first. The bot sends each screenshot to Claude Fable 5.1 once and posts the reply, which sometimes misses the smaller panels.

A single pass is not how Claude Fable 5.1 does its best work on complex visuals like dense charts. It is strongest when it can iterate: analyze the picture, crop into a region, and visually verify what it found there. The bot needs to give it a way to take those steps. For the full benefit, run Claude Fable 5.1 as an agent with a container holding the raw screenshots and basic image-processing libraries, PIL and OpenCV for example. Where a container is too much overhead, a tool that returns a chosen region cropped and enlarged also helps.